**Briefing: Whiteboard access through the Zoom Plugin for Claude**

*Purpose.* This briefing is for a team that uses the Zoom Plugin for Claude and wants Claude to work with Zoom Whiteboard tools.

*The connector.* Whiteboard-specific MCP (Model Context Protocol) workflows go through `zoom-whiteboard-mcp`. It is one of the plugin's connectors, meaning the Zoom MCP servers bundled with it, and its endpoint is `https://mcp-us.zoom.us/mcp/whiteboard/streamable`.

*What connecting provides.* Whiteboard-specific tool access, when applicable, is one of three additions that the plugin's connectors bring. The second is live discovery and execution of MCP tools against Zoom-hosted MCP servers. The third is real workflows for meeting search, recording resources, and documents.

*The credential.* The Whiteboard MCP server expects a bearer token in its own environment variable:

```bash
export ZOOM_WHITEBOARD_MCP_ACCESS_TOKEN="your_zoom_user_oauth_access_token"
```

The placeholder points to a Zoom user OAuth access token, the same kind shown for `ZOOM_MCP_ACCESS_TOKEN`, which authenticates the main Zoom MCP server. The third variable, `ZOOM_DOCS_MCP_ACCESS_TOKEN`, belongs to the Zoom Docs MCP server and is shown with a Zoom Docs MCP access token as its placeholder.

*The required follow-up.* Setting the Whiteboard token, or rotating it later, must be followed by restarting Claude Code or re-enabling the plugin. Either action restarts the MCP servers with the new environment. The same rule holds for the main Zoom and Zoom Docs tokens.